Plaud, the Claude marketplace plugin that connects a user's Plaud AI voice recordings to Claude, provides five tools. Its listing names them in this order:

- `list_files`
- `get_file`
- `get_note`
- `get_transcript`
- `get_current_user`

Four of the five names begin with `get_`, and the remaining one, `list_files`, begins with `list_`.